**Working folder for engagement survey analysis**

A working folder in Claude Cowork is a folder on your machine that Claude reads from and writes to. For engagement survey analysis, drag three files into it: the raw survey CSV, the org roster used for segmentation, and last cycle's brief. Then point Claude at the folder. Claude writes the People brief (a one-page summary of survey themes) and the action plan back to the same place. With the export and the roster both present, team and tenure cuts come from your real structure.